# Decision guide: which provisioning fix fits the complaint?

This guide covers Claude and Claude Console organizations that provision users from an Identity Provider (IdP). Just-in-time (JIT) provisioning creates accounts at first login and is available for Team plans, Enterprise plans and Console. SCIM directory sync works without a login and is available for Enterprise plans and for Console organizations that have their own parent organization or are joined to an Enterprise parent. Group mappings link IdP groups to roles in either mode.

| Complaint | First action | Follow-up |
|---|---|---|
| A correctly assigned user shows in the SCIM directory but is not a Claude member. | Check available seats in Organization settings > Organization and access, and buy more if needed. | With seats free, click "Sync now" beside Directory sync (SCIM) to provision the waiting accounts. |
| A member has the wrong role. | Verify the user's group in the IdP, then verify that the group is mapped to the correct role in Organization and access. | Apply the change as described below. |
| You lost Admin or Owner access after enabling group mappings. | Ask another Admin or Owner to restore your role. | They use Organization settings > Organization in Claude, or Settings > Members in Console. |

A corrected role reaches the user differently in each mode. Under JIT, the user has to log out and log in again. Under SCIM, clicking "Sync" prompts an immediate sync, and otherwise the change arrives with the automatic sync cycle.